**Q: The MuleSoft MCP server has three monitoring tools, correct? What are they called?**

Correct: three tools on MuleSoft's Claude marketplace listing carry "monitoring" in their names. They are `fetch_monitoring_overview`, `fetch_monitoring_instance` and `fetch_monitoring_drill_down`. Each starts with the prefix `fetch_monitoring_`, which sets them apart from the server's four cost tools, whose names start with `fetch_cost_`. The listing describes the Monitor feature of the MuleSoft MCP (Model Context Protocol) server as tracking traffic, cost and performance across every service in a consolidated view.